Marta maintains build scripts for a game studio and runs Claude Code with its sandbox on. Her asset pipeline writes to cache folders spread across the disk, and the sandbox's file restrictions keep getting in the way. She has thought about switching the whole sandbox off, but she still wants limits on outbound network traffic from commands.

Claude Code has a setting for that split. Version 2.1.216, released on July 20, 2026, added `sandbox.filesystem.disabled`, which skips filesystem isolation while keeping network egress control, meaning control over outgoing connections. With it, Marta gives up the filesystem half of the sandbox and keeps the network half. She can confirm that her installed version is 2.1.216 or later by running `claude --version`.